**Q: Half our developers use the Code tab in the Claude Desktop app rather than a terminal. Do the managed OpenTelemetry settings mean anything for them?**

They do. Code tab sessions in the Claude Desktop app read managed OpenTelemetry settings, the administrator-provided variables such as `CLAUDE_CODE_ENABLE_TELEMETRY` and `OTEL_EXPORTER_OTLP_ENDPOINT`. They read them from the sources that reach each kind of Desktop session, so check that the source you use for managed settings reaches the kind of session your developers run. Don't rely on the OpenTelemetry form for Cowork in the admin console's Data and privacy settings for this. That form applies to Cowork sessions only, and the Code tab doesn't export to a collector set there.